**Q: I'm new to the Anthropic Terraform provider and saw a resource called `anthropic_beta_claude_tag_slack_channel`. What does it stand for?**

It represents one Slack channel that has been set up for Claude Tag. The resource holds the settings that the channel itself stores or, with `include_inherited`, the settings that apply in the channel. Those two views can differ because a setting that a channel does not store is inherited.

The resource belongs to the Anthropic Terraform provider, which manages an Anthropic organization and Claude Managed Agents resources as code. The provider is public beta, pre-release software, so breaking changes may require updates to your configuration. Its only official source address is `anthropics/anthropic`, and `terraform init` installs it from the Terraform Registry for any configuration that uses `source = "anthropics/anthropic"`.